A user's existing context, skills, and connectors stay available when a Claude conversation turns into a larger job or a visual one. Anthropic said on September 16, 2026 that any conversation can draw on the capabilities of Claude Cowork and Claude Design, because Claude can now work out what the task requires. This is how the unified Claude experience, created by merging Cowork with chat, handles the choice that users previously made themselves.